**Method and path for fetching an RBAC Group?**

Writing an HTTP client. Need the verb and URL path for reading one RBAC Group from the Claude API.

**Answer:** The verb is `GET`, and the path is:

```
GET /v1/organizations/rbac_groups/{rbac_group_id}
```

Replace `{rbac_group_id}` with the ID of the group you want. Against the API host, the full URL becomes `https://api.anthropic.com/v1/organizations/rbac_groups/` followed by that ID. The endpoint is named Get RBAC Group, and you will find it in the beta organization part of the Claude API reference. It works only for Claude Enterprise organizations, since the RBAC Groups API is restricted to them.